`/pay-the-bills` is a skill in Claude's Small Business plugin that codes bills, checks that the cash is there and lines up the payment run for the user's OK. It runs three other skills: `ap-processor`, `cash-flow-snapshot` and `month-end-prep`. On its own, `ap-processor` pulls bills from the inbox or from uploads, codes them to the right account and lines up who to pay. The tools `ap-processor` uses are Expensify, Gmail, Intuit QuickBooks, NetSuite, Notion, Ramp, Xero and Zoho Books.